**What "no clause found" means in a Claude NDA review**

Seeing "no clause found" beside a list of sections means Claude read those sections and located nothing on that playbook position, and you should search the draft yourself to confirm. Where a clause exists but departs from the playbook, the review supplies fallback wording and a single line in plain English for the deal team. Both behaviors are written into `/nda-first-review`, the example skill in the Claude for legal tutorial.